**How should I put a model-specific extension from Anthropic into our project plan for customer ZDR?**

Track it as a separate deadline for that one model. Normally a platform completes the eligibility steps for zero data retention (ZDR) before offering ZDR to a customer (an "end customer") on the models the check covers. When Anthropic has given you a later date for a specific model, you complete the steps for that model by that date instead. Leave accepting the Platform Zero Data Retention terms as its own item in the plan, because you might need to accept them before the later date arrives. Acceptance carries a risk of its own: done too early, it can give ZDR to end customers who aren't eligible.